# Authentication in the Zoom UI Toolkit: server and browser

The Zoom UI Toolkit relies on Zoom Video SDK authentication. That dependency is stated in the UI Toolkit environment-variables reference of the partner-built Zoom plugin, a Claude plugin for Zoom integrations found in Anthropic's knowledge-work-plugins GitHub repository. The values involved can be followed from Zoom Marketplace to the server and then to the browser.

Credentials begin in Zoom Marketplace. A developer opens the Video SDK app there and goes to App Credentials, a route the reference writes as Zoom Marketplace -> Video SDK app -> App Credentials. That page is where the values for both `ZOOM_VIDEO_SDK_KEY` and `ZOOM_VIDEO_SDK_SECRET` come from.

Tokens are made on the server. The token is named `VIDEO_SDK_JWT`, where JWT stands for JSON Web Token, and the plugin classes it as a runtime-only value. It is therefore absent from the list of standard `.env` keys, the settings that a developer writes into the app's configuration file. The instruction attached to it reads: "Generate server-side and return short-lived tokens to the browser."

The browser is the client in this arrangement, and what it receives from the server is the short-lived token. The secret is treated differently: the Zoom plugin warns that `ZOOM_VIDEO_SDK_SECRET` must be kept off the client. A design that places the secret in browser code so that tokens can be generated there breaks both instructions at once, since it moves token generation away from the server and puts the secret on the client.